The microphone button on the Claude Android widget (Android 8.0 Oreo and above) starts a new chat and begins voice dictation. The first time a user uses this feature, a brief explanation appears about how automatic recording works. The user may also need to grant voice permissions if they haven't already done so.